Three different needs lead to three different ways of getting events out of a Claude Managed Agents session. A progress display that updates as the agent works needs real-time delivery, which comes from the SSE (Server-Sent Events) stream at `GET /v1/sessions/{id}/events/stream`. A script that collects events in pages and cannot wait needs an immediate answer, which comes from polling `GET /v1/sessions/{id}/events`. A backend that only cares when a session changes state, and wants Anthropic to push that news to its own HTTPS endpoint, uses webhooks.